**The Mac build machine stops accepting connections**

After IT rolled out a new Claude Desktop setting, Chidi, a mobile developer, could no longer open sessions on the team's Mac mini, although the job he had started there was still running.

The setting was `sshHostProgramsPreinstalled`. When it is `true`, SSH remote sessions run the remote server and Claude Code from the root-owned folder `/usr/libexec/claude-desktop-ssh` rather than the user's home directory. With the key on, Claude Desktop refuses hosts that aren't Linux, and it refuses Linux hosts that have no version it accepts.

A remote server that already runs on a refused host keeps running, with the work under it, but a device with the key on can't connect to it. Administrators should list their non-Linux hosts and unprepared Linux hosts before turning the key on.